Omar Kovalenko knows that his MCP connections are kept by a background process, so he assumes a relative path like `build/index.js` would be looked up wherever that process happens to run. He has started typing full absolute paths to be safe.

With `mcpdo`, the experimental client from `@modelcontextprotocol/inspector`, he can drop the habit. A stdio server (one launched as a local command) started through `mcpdo connect` takes its working directory and its command lookup from the shell where `connect` was typed. The `mcpdod` daemon's own directory and lookup play no part.

```bash
cd ~/projects/weather-server
mcpdo connect node build/index.js
```

Here `build/index.js` resolves inside `~/projects/weather-server`, and the bare name `node` resolves to the same program Omar's shell would run.